**Q: I left `description` as "TODO" on my tool because I assumed it's a comment for other developers. Does Claude even look at it?**

It does, so replace the placeholder. On the Claude API the `description` is sent with the tool definition, and Claude determines whether to call a tool from the user's request and that description. Anthropic's tool-using agent tutorial, which runs on `claude-opus-5-6`, gives its calendar tool one sentence that says what the tool does: "Create a calendar event with attendees and optional recurrence." This Python definition uses that sentence with a shortened schema:

```python
{
    "name": "create_calendar_event",
    "description": "Create a calendar event with attendees and optional recurrence.",
    "input_schema": {
        "type": "object",
        "properties": {
            "title": {"type": "string"},
            "start": {"type": "string", "format": "date-time"},
            "end": {"type": "string", "format": "date-time"},
        },
        "required": ["title", "start", "end"],
    },
}
```